While teaching a new colleague Terraform, Olu wants a short sample of their organization's Anthropic traffic caps that fits on one screen. The colleague asks what happens when nobody says how many to retrieve.

The answer lies in `max_items`, an optional number argument of the `anthropic_rate_limits` data source in the Anthropic Terraform provider (public beta). It sets the maximum number of items to fetch. Olu asks for at most three:

```hcl
data "anthropic_rate_limits" "sample" {
  max_items = 3
}
```

When `max_items` is unset, all items are fetched. A value of 0 does the same thing, so writing `max_items = 0` brings back the whole list of rate-limit entries and is no way to request an empty result. For a capped sample, Olu needs a number above zero, and for the complete set he can drop the line.